**Q: Need help writing and checking Google Analytics Data API queries in Claude. Which skill?**

Use `ga4-data-api-report-planning`, one of the 12 Google Analytics 4 (GA4) skills in the Google Analytics Skills – Automations.app plugin in the Claude marketplace. It drafts report requests for the Google Analytics Data API, and those requests are read-only. It also validates four things: whether dimensions and metrics are compatible, aggregation, pagination and quota. The listing gives two uses for the skill, which are writing API query specs and doing QA on responses, so it applies both to the request you plan and to the result that comes back.